**Reference card: where Claude's thinking progress updates run**

*What the feature does.* It returns short progress updates during an agent turn as `thinking` blocks that hold text. An application can display them, and can count the steps without them to decide when to remind a quiet agent.

*How to turn it on.* Send the beta `thinking-display-updates-2026-08-18` and set the display mode. In the Python SDK:

```python
betas=["thinking-display-updates-2026-08-18"],
thinking={"type": "adaptive", "display": "updates"},
```

*Supported models.*

| Family | Model IDs |
|---|---|
| Fable | `claude-fable-5-2`, `claude-fable-5-1`, `claude-fable-5` |
| Mythos | `claude-mythos-5-2`, `claude-mythos-5-1` |
| Opus | `claude-opus-5-6`, `claude-opus-5-5` |
| Sonnet | `claude-sonnet-5-6`, `claude-sonnet-5-5` |

*Platforms.* The status is beta on all of them:

- Claude API
- Claude Platform on AWS
- Amazon Bedrock
- Amazon Bedrock (bedrock-runtime), where the beta name belongs in the `anthropic_beta` array of the request body
- Claude Models on Google Cloud, Anthropic managed
- Claude Models on Google Cloud, Google managed
- Microsoft Foundry

*Data retention.* The feature is eligible for zero data retention (ZDR). Restrictions apply to Covered Models.

*The reminder half of the pattern.* Nudging a silent agent uses a turn-scoped system message, a `system` entry with `clear_at` whose instruction lasts until the next user message. Where such messages aren't available, put a request for regular updates in the system prompt instead.